Data can leave a Claude Managed Agents (beta) session through either web tool: inside a fetched URL, which delivers it to the target site, or inside a search query. An `allowed_domains` allowlist on search filters where results originate and leaves the query's content unrestricted. So an agent holding data that should stay out of queries needs approval on each search, `always_ask` on `web_search`, while other agents can use `always_allow`. The URL risk calls for server evaluation of each fetch, which means setting the `permission_policy` of `web_fetch` to `auto`.